**A teammate told me hourly is the fastest a scheduled task can run in Claude Code Desktop, and that every task has to repeat. True?**

Neither claim holds in general. The once-per-hour limit applies to the scheduling forms. If you ask Claude in a local Desktop session to set the schedule, it isn't held to that limit, and the minimum interval becomes 1 minute. Claude can also set a single run at a future time.

Describe what you want in plain language. For a short interval:

```
run the test suite every 30 minutes
```

For a one-off run:

```
next Monday at 9am, summarize the pull requests merged since Friday.
```

These are local tasks, so the app must be open and your computer awake when they come due.